**Keeping embeddings between runs of a Claude classifier**

Embeddings computed in one run survive to the next in the Claude Cookbook's "Classification with Claude" guide because the vector store is pickled to `./data/vector_db.pkl`. Three things go into the file: the training embeddings, their metadata, and the cache of query embeddings, serialized as JSON. A write follows the initial embedding of the data and each search, so newly cached queries are kept too. Trying to restore without the file produces a `ValueError`. In the Python `VectorDB` class the write is `save_db()` and the restore is `load_db()`. Two lines create the store and load the training set, held in `data["train"]`:

```python
vectordb = VectorDB()
vectordb.load_data(data["train"])
```